`meeting.participant_left` fires over Zoom WebSockets when a participant leaves a meeting. In the sample payload of the partner-built Zoom plugin's event reference, `payload.object` contains a nested `participant` object with `id`, `user_name`, `leave_time` and `leave_reason`. The sample value of `leave_reason` is "left the meeting".

```json
{
  "event": "meeting.participant_left",
  "payload": {
    "account_id": "abcD3ojkdbjfg",
    "object": {
      "id": 1234567890,
      "uuid": "abcdefgh-1234-5678-abcd-1234567890ab",
      "participant": {
        "id": "participant123",
        "user_name": "John Doe",
        "leave_time": "2024-01-25T10:45:00Z",
        "leave_reason": "left the meeting"
      }
    }
  }
}
```